Reviewing agent sessions in a self-hosted deployment of Claude Managed Agents is the job of the feature called risk detection. Sessions get reviewed during checks, which happen daily after an initial run. An operator planning costs should count these reviews as paid model usage, since each one calls Claude Haiku 5.5 and appears as a charge from the server's inference provider. Administrators can limit that spend by choosing fewer agents for review.